On Windows, the Claude Desktop card "This computer won't start Claude's SSH sign-in helper" means that the operating system blocked a helper program that shows the OpenSSH client's prompts in an SSH remote session. Allow the helper programs in application control, then have the user try again. A fallback exists in Claude Desktop 4.16336.0 or later: when `sshTransport` is unset or `auto` and the app itself can't start the helper, the built-in SSH client connects instead.